A developer bounced Rafael's bug report back with a note saying she could not make the error happen. Rafael, a technical support specialist at an e-commerce platform, had described the symptom but not how to trigger it or on what setup.

For bugs, the escalation brief template in the customer-escalation skill of Anthropic's customer-support plugin has a place for what he left out. Reproduction steps are the actions that make a bug appear, and the template numbers them, then adds the expected result, the actual result and environment details:

```
1. [Step]
2. [Step]
3. [Step]
Expected: [X]
Actual: [Y]
Environment: [Details]
```

This Reproduction Steps section is filled in if applicable, meaning when the issue is a bug. Rafael gets a brief in this format by running `/customer-escalation` with his issue description.